The `commands/` format for Cowork plugins is labelled legacy by Anthropic's create-cowork-plugin skill, which prefers `skills/*/SKILL.md` for new plugins. Its reason is that the Cowork UI now presents commands and skills as a single "Skills" concept. Commands still work, but the skill advises using them only when an author specifically needs the single-file format with `$ARGUMENTS`/`$1` substitution and inline bash execution.